**I live in Claude Console all day for API keys. Why is there no option there for a Compliance Access Key?**

Those keys aren't issued from Claude Console (`platform.claude.com`). Sign in to claude.ai, open **Organization settings**, and go to the **API** page (`claude.ai/admin-settings/api-access`). That is where a Compliance Access Key for the Compliance API is created.

You also won't find your Claude Enterprise parent organization in Console, since parent organizations don't appear there at all. The parent is the organization that centralizes identity, SSO and SCIM for the tenant. It carries no workloads, no Claude API keys and no Admin API keys.